A biochemistry lecturer preparing a class notices that one protein scores almost zero in a prediction table and wonders whether the predictors simply fail on it whatever its partner.

Binder Gauntlet's back-test (`backtests.md` in Anthropic's anthropics/life-sciences repository) includes a scale control that speaks to this. Barstar, used as a negative against PD-L1, was also paired with its own partner barnase (PDB 1BRS), a different target. That pair scored 0.89 on ipSAE, the interface confidence measure, in both ESMFold2 configurations, fast and full. Two conditions apply: no alignment exists for barnase, so the full configuration ran in single-sequence mode, and Protenix was not run on this pair for the same reason. The row therefore has no "all three" mean. Against PD-L1, barstar's mean across the three programs was 0.03.